**Q: I've used scANVI on a few projects, but this time the transferred cell type labels are poor. What's worth trying?**

For poor label transfer with scANVI, the scvi-tools troubleshooting guide in Anthropic's Bio-Research plugin (anthropics/knowledge-work-plugins) recommends three steps. Check how the labels in `cell_type` are distributed. Relabel low-confidence cells, those with a `prediction_score` below 0.5, as "Unknown". Finally, train the underlying scVI model longer, for up to 300 epochs, before building scANVI from it and training scANVI with `max_epochs=100`.

```python
print(adata.obs['cell_type'].value_counts())

adata.obs.loc[adata.obs['prediction_score'] < 0.5, 'cell_type'] = 'Unknown'

scvi_model.train(max_epochs=300)
scanvi_model = scvi.model.SCANVI.from_scvi_model(scvi_model, labels_key="cell_type")
scanvi_model.train(max_epochs=100)
```